"Prompting best practices" and Anthropic's blog post on best practices for prompt engineering have similar names but different jobs. The first is the reference page that documents Claude-specific prompting techniques. The second, published at https://claude.com/blog/best-practices-for-prompt-engineering, deals with general prompt engineering craft beyond those Claude-specific techniques. A question about how to prompt Claude in particular belongs to the reference page, while a question about the wider craft belongs to the blog post.